**What breaks today and what breaks later: the rollout schedule for `limited` sandboxes**

Claude Managed Agents is in beta under the header `managed-agents-2026-04-01`. When code running in one of its `limited` cloud sandboxes calls the Claude API, certain requests are rejected, and the rejections do not all begin at once. The dividing date is December 14, 2026. Until then, only a small group of errors is in force. From that date the remaining errors reach sandboxes in stages.

The early group has three members. Results are given for a key from the session's organization and for a key from another organization.

1. *Memory store writes.* Creating, updating or deleting a memory store or a memory, archiving a memory store, and redacting a memory version return 403 whichever organization owns the key. This covers Claude API calls only. Stores mounted under `/mnt/memory/` stay readable and writable as files for the agent, within each store's access mode.
2. *OAuth credentials with a refresh block.* Creating or updating an `mcp_oauth` vault credential returns 403 with any organization's key when the request includes `refresh` (`Refresh` in C# and Go). Without that block, creating the credential or updating its `auth` falls under the later schedule: 403 in stages from December 14, 2026 for another organization's key, and from a later date for the session's organization's key.
3. *OAuth credential validation.* Validating an `mcp_oauth` credential returns 400 with the session's organization's key, and 400 or 403 with another organization's key.

Staging has a practical consequence for testing. A restricted call outside these three groups can succeed in a sandbox now and fail once its stage arrives, so a successful response says nothing about whether the call may stay. Move every restricted call out of the sandbox, including those that still work.